An engineering manager now receives far more machine-written code than her reviewers can read. She wants a check on that code before release, and she is curious where a checking tool would actually execute anything it tests.

CodeRabbit works on this problem. Anthropic's article of September 23, 2026 says that CodeRabbit builds on Claude to validate AI-generated code so engineering teams can control what ships. Its agents write and test code, which means they need a safe place to run it. CodeRabbit runs its coding agents on Vercel for that purpose, using Vercel Sandbox to isolate each agent's code and Vercel Workflows to coordinate the jobs. The division of labor answers her second question: Claude is what CodeRabbit builds on, and Vercel is where the agents' code runs.